The landing pages that indie developer Hana gets from Claude work fine but look like templates. She wants them to feel hand-crafted, and she doesn't want to read paragraphs of design reasoning with each one.

A design Skill, which packages instructions that Claude applies to visual requests, can spell out this working method. With code execution and file creation on in Settings > Capabilities > Skills, Hana asks Claude for a Skill instructing it to start with a functional version and then elevate it, and to question every choice of typography, color, layout and spacing. She adds that it should draw on professional references such as Stripe, Linear, Apple, Bauhaus and Swiss design. Her last instruction is that she sees only the polished result unless she specifically asks to see the design thinking process.